**After I cut the first 40 messages and inserted a summary that my script wrote, the remaining turns started failing. What did I miss?**

The thinking in the turns you kept was produced after the history you just replaced. On Claude models with preserved thinking, such as Claude Sonnet 5.5, that makes it invalid, so the request fails the prefix check and can get a 400 error.

When your own code writes the summary, or cuts older turns with no summary at all, you have two options: remove the kept turns' thinking, or send `"drop_block"`. Each further cut invalidates the kept turns' thinking again, so cut rarely and take out a lot each time. On-demand compaction, where the Claude API writes the summary, can keep recent thinking under its conditions.